Storing a paused Claude turn to finish later raises practical design questions. How long the saved token lasts affects when the next request must go out. How large the token is affects where it can be kept. Which request fields are allowed to differ affects how the resuming request is built. Token lifetime, token size and the fields that can change are all among the request rules and limits of Resumable Messages, the Claude API feature that lets a turn pause and resume. It is in beta, uses the header `resumption-2026-10-08`, and supports models such as `claude-fable-5-2` and `claude-opus-4-8`.